HIPAA readiness has three properties that an administrator on Claude Platform on AWS should know before enabling it. Its scope is the whole organization. It isn't inherited, so having it on another Anthropic organization doesn't bring it to this one. It is also permanent: once it's on, an administrator can't disable it. Anthropic's feature eligibility table and its description of what HIPAA readiness does not cover are the two things to check first.